**Checking size before reading a file**

*Skeptical senior dev:* Branching on a tool's output needs the model to look at that output first, right? I'd like a size check to decide how a file gets read.

*Answer:* Code can make that decision. With programmatic tool calling on the Claude API (code execution tool `code_execution_20260120` or later), conditional tool selection looks like this in Python:

```python
path = "/tmp/example.txt"
file_info = json.loads(await get_file_info({"path": path}))
if file_info["size"] < 10000:
    content = await read_full_file({"path": path})
else:
    content = await read_file_summary({"path": path})
print(content)
```

The metadata call goes first, and `json.loads` parses its string result. A `size` below 10000 leads to `read_full_file`. At 10000 or above, `read_file_summary` runs instead. The three functions are your own tools.